People and Portfolio are two sections of the IP practice profile kept by the ip-legal plugin in Anthropic's claude-for-legal repository. As the `/ip-legal:customize` skill lists them, People covers IP counsel, outside firms by IP type, the enforcement escalation chain and the invention committee. Portfolio covers patent families, trademark classes, key marks, countries of registration and watch services. The skill shows both with a one-line summary of the current value so the user can pick one to change.